**Briefing: Claude Fable 5.1 and Claude Mythos 5.1**

Anthropic's changelog announced two models together, each for a different audience.

**Claude Fable 5.1** is the successor to Claude Fable 5. Anthropic names three kinds of work for it: long-running agentic coding, knowledge work, and research. It is offered in four places: the Claude API, Amazon Bedrock, Google Cloud, and Microsoft Foundry.

**Claude Mythos 5.1** shipped alongside Fable 5.1. Its audience is narrower, because it is for participants in Project Glasswing.

**Capacity.** The two models have the same token limits. The context window, meaning the amount of text a model can work with at one time, is 1M tokens by default. A separate limit, max output tokens, caps how much the model can generate, and it is 128K on both Fable 5.1 and Mythos 5.1.

**Price.** Anthropic lists both models at $10 / $50 per million tokens. Claude Fable 5 carries the same figures, so a team that moves from Fable 5 to Fable 5.1 sees no change in those two rates.

**Summary for planning:**

- Predecessor of Fable 5.1: Claude Fable 5
- Who Mythos 5.1 is for: Project Glasswing participants
- Default context window, both models: 1M tokens
- Max output, both models: 128K tokens
- Listed price, both models: $10 / $50 per million tokens